`"ok": true` is one of the two decisions that a Claude Code prompt-based hook (`type: "prompt"`, where a Claude model evaluates your prompt and the hook's input) can return. On this answer, Claude Code handles the action just as it would if the hook didn't exist. The response therefore doesn't pre-approve anything: permission prompts still apply.

```json
{"ok": true}
```